# How to let members share plugins in a Claude Team or Enterprise organization

Members can pass a plugin they made to specific colleagues without involving an Owner, provided the organization's policy allows it. These steps are for Owners, and for Enterprise members whose custom role includes managing the organization's libraries.

**1. Allow sharing with people.** Go to **Organization settings > Plugins & skills > Policy** and turn on **Skill sharing**. Despite its name, the switch covers both skills and plugins that members made, shared with specific people in the organization. If **Policy** is its own page in your organization settings, the switch is called **Members can share plugins with each other**.

**2. On Enterprise, allow sharing with groups.** Turn on **Share with groups** so members can also share with user groups. It works only while **Skill sharing** is on as well. On a standalone **Policy** page its name is **Members can share plugins with groups**.

**3. On Enterprise, check custom roles.** A member with custom roles also needs capabilities. Open **Organization settings > Roles**, choose a role, and use its **Capabilities** tab:

| To share with | Capabilities needed |
| :- | :- |
| People | **Share skills and plugins with org members** |
| Groups | **Share skills and plugins with org members** and **Share skills and plugins with groups** |

**4. Decide on publishing separately.** Sharing reaches chosen recipients. Publishing puts a plugin in the organization's library: on Team and Enterprise plans, a member selects **Publish to org** on the page of a plugin they made. Whether publishing is allowed, and whether each request waits for approval, is the Owners' decision, made with the **Publishing** setting under **Policy**.